Archive Tunnel Certificate, part of the Claude API's research-preview Tunnels API, withdraws trust from a CA certificate without deleting it. After the call, the certificate is no longer in the set that Anthropic trusts for that tunnel, yet its record is retained. The endpoint is `POST /v1/tunnels/{tunnel_id}/certificates/{certificate_id}/archive` and requires `anthropic-beta: mcp-tunnels-2026-06-22`. If the archived certificate was the tunnel's last non-archived one, MCP traffic is rejected until a new certificate is added.